How many artifacts were made, how many different users made them, and how many were published: every row from Get Artifact Activity in the Claude API answers these three questions for the requested UTC day. The numeric fields are `artifacts_created_count`, `distinct_user_count` and `published_artifacts_created_count`, and the last is never larger than the first. Counts are kept per bucket, meaning one combination of artifact MIME type and shared status. In the `data` array of `GET /v1/organizations/analytics/artifacts`, those bucket keys are the string `artifact_type` and the boolean `is_shared`.